One scope lets a key read the IP allowlist (beta), call any Connectors API `GET` endpoint (beta) or Plugins API `GET` endpoint, and use all read endpoints of both the Compliance API and Admin API user management. The same scope gives no access to spend limits or analytics reports, or to any other API. In Claude Enterprise, that coverage belongs to an Enterprise Admin API key holding `read:org_audit`.